When a Claude Enterprise organization requests its members' effective spend limits from the Claude API and gets HTTP 200, the body is a JSON object holding the rows and a pagination cursor. The spend summary rows are in the `data` array, and the cursor is in `next_page`. This is the response shape of List Effective Spend Limits, `GET /v1/organizations/spend_limits/effective`, which Claude Console organizations cannot use. Pages are split by member, so one member's period rows stay together.